**Pre-registering the scrub predicate**

Pre-registering the scrub predicate means fixing, before any scores exist, the rule that flags anomalous zeros in an eval of a Claude-powered app. A typical predicate matches an attempt that completed with score 0 at a wall-clock time and request count far below the task's normal floor. Applying the rule does not replace the original figures: a hill-climbing report shows both the raw result and the scrubbed result, the latter with the predicate applied.